Sorting through the server folder of a catering company's menu-costing agent, a developer finds two kinds of local work: a few files that the team created itself, and a shipped file that someone tweaked by hand.

In a Docker Compose upgrade of self-hosted Claude Managed Agents to 0.20.0, these get different treatment. Files that the team added to the old Compose directory are copied to the new one. If any are the team's own Compose files, the developer checks that their relative paths still resolve from the new location.

The tweaked file came from the old archive, so it stays behind. Copying it over its new counterpart would throw away whatever the new release changed. The developer repeats the same edit in the new file. `.env` and `compose.config.yaml` are handled separately: the upgrade command copies both.